A bicycle courier cooperative's developer gets a call: a coordinator left herself logged in to Claude on a shared library computer. Nobody has created an Admin API key for the co-op's Claude Enterprise (claude.ai) organization yet.

No code is required. An owner can open the Members page at https://claude.ai/admin-settings and use the **Sign out everywhere** action on the coordinator. It does the same as the Admin API's beta `POST /v1/organizations/users/{user_id}/sign_out` endpoint: it ends the same sessions, trusted devices and OAuth tokens, and removes the same push-notification registrations.

The action has one exception. An owner can't use it on their own account, so if the forgotten login had been the owner's, the place to end those sessions would be their account settings in claude.ai. To automate the step later, the primary owner creates a key with the `write:members` scope.